**Q: I've got two TRES exports that both open with Summary and Inventory Reconciliation tabs. How do I know which is the Ledger Reconciliation and which is the Cost Basis Roll Forward?**

Look at the remaining tabs. According to the tres-report-analyzer skill in the TRES Finance plugin for Claude Code, a Ledger Reconciliation export has seven tabs: `Summary`, `Inventory Reconciliation`, `Running Token Reconciliation`, `Running Fiat Reconciliation`, `Historical Token Reconciliation`, `Historical Fiat Reconciliation` and `Roll Forward Reconciliation`. A Cost Basis Roll Forward export has `Summary`, `Inventory Reconciliation` and a `raw_data` tab with Cost Basis columns, about 29 columns in all. The running, historical and roll forward reconciliation tabs point to the first report, and the `raw_data` tab with Cost Basis columns points to the second.